While reviewing a pull request, a build engineer named Tobias notices that a colleague's commit adds a JSON file to the repository root, yet the tool connections Tobias set up himself in Claude Code never show up there. He wants to know what lives where before approving.

Claude Code keeps MCP server definitions, the entries that connect it to external tools over the Model Context Protocol, in two files. Servers at `local` scope go in `~/.claude.json`, under the entry for the current project. Servers at `user` scope go in the same `~/.claude.json`, under the top-level `mcpServers` key. Servers at `project` scope go in `.mcp.json` in the project root, which everyone who clones the project gets.

His colleague's file is the project-scope one, and his own servers sit in `~/.claude.json`. He doesn't need to edit either file by hand, but the locations help with debugging and version control.